In the Claude marketplace, the Verified developer tier marks plugins whose developers have had their identity verified by Anthropic. One plugin holding that tier can be found under both the Marketing category and the Websites category, and it offers writing skills for use with Bluesky. Automations.app made it, and its full listed name is Bluesky Posts Skills by Automations.app.